**`"project"` in the Claude Agent SDK's `settingSources`: what does it load, and from where?**

It loads three groups of files, each with its own search range. Here `<cwd>` means the working directory from the `cwd` option, or the process's current directory when that option is unset.

- Project `settings.json` and hooks come from `<cwd>/.claude/`.
- CLAUDE.md and `.claude/rules/*.md` come from `<cwd>` and its parent directories.
- Skills, commands, and subagents come from `<cwd>` and every parent directory up to the repository root.

An agent started in a subfolder of a repository can therefore find a skill kept at the repository root, while a `settings.json` at that root is not loaded. In Python the option is spelled `setting_sources`.